The `dsar-response` skill in Anthropic's privacy-legal plugin supplies a reply for Claude to draft when the sender of a Data Subject Access Request (DSAR) cannot be verified:

```markdown
We were unable to verify that this request came from the individual whose data
is at issue. To proceed, please [verification step]. We cannot provide personal
data in response to a request we cannot verify.
```

According to the skill, this "pauses the clock (arguably)", but it warns against sitting on the request. The message asking for verification should go out within a few days, "not on day 29."